The data-visualization skill in Anthropic's Data Analyst plugin opens its color principles with two rules. The first, "Use color purposefully", states that "Color should encode data, not decorate". The second, "Highlight the story", tells the chart maker to pick a bright accent color for the key insight and to grey everything else on the chart.